`latency_probe.py` is a script that comes with the `latency-optimize` workflow of the Claude API skill, the workflow for cutting time per completed task. The script, also called the probe, times one request shape without running the application. Its scope is that single shape. For an agent, the wait that matters is wider: every call in the loop plus everything that happens between the calls.